Fresh from a conference talk, a developer wants to try caching and a smaller model on a flight-rebooking agent built on the Claude API. The agent's logs show most of each task going to a slow airline lookup.

Each idea deserves two questions: does it fit this code, and what can it break? Caching's gain in seconds can be too small to see, and a smaller model can finish later, which shows up only in measurement. Either may change the answers until an eval says otherwise.

Then there is reach. The airline lookup is tool execution, time spent outside the model, and neither idea touches it. Shortening that part takes a lever aimed at time outside the model. `/claude-api latency-optimize` keeps the named ideas as its scope and mentions such a lever once, after assessing them.